**Q: On a Claude API user profile, I've been setting `country` to where our company is based, and I assumed `reference_id` must be unique. Correct?**

Both assumptions are off. A user profile describes one of your end customers, and `external_user_details.country` holds that customer's country, not your own. The `reference_id` field takes the stable identifier you use for the customer, and uniqueness isn't required. This Python SDK call registers a US customer whom you know as `cust-8f2a1c`:

```python
import anthropic

client = anthropic.Anthropic()

profile = client.user_profiles.create(
    external_user_details={"reference_id": "cust-8f2a1c", "country": "US"},
)
```

Here `US` is right because of where the customer is, wherever your company happens to be.